**What is the Better Stack plugin I see in the Claude marketplace, and what does Better Stack actually do?**

Better Stack is a plugin listed in the Claude marketplace, and it can be added to Claude from its listing page. The listing describes Better Stack's offering in one line: "Cloud hosting, observability, error tracking, real user monitoring, incident management, AI SRE and an MCP server." That makes seven areas, from hosting through monitoring and incident handling to an MCP server. The plugin itself bundles skills for working with Better Stack, such as dashboard-builder for dashboards and connect-betterstack for connecting that MCP server.